Before approving new software for her team, an engineering manager named Adaeze likes to see exactly what it exposes. One of her developers has asked to use an AI coding assistant for SAP application work, and she wants a full inventory to put in the team's notes.

The request concerns the SAP Fiori MCP Server, a connector in the Claude marketplace for generating and adapting SAP Fiori elements applications. Its listing shows nine tools:

```
search_docs
list_fiori_apps
list_sap_systems
download_odata_service_metadata
generate_fiori_app_odata
generate_fiori_app_cap
list_functionality
get_functionality_details
execute_functionality
```

Adaeze copies the names exactly and sorts them by their opening word. Three begin with `list`, two begin with `generate`, and the remaining four begin with `search`, `download`, `get` and `execute`. That count of three, two and four accounts for all nine tools of the connector.